**Where do I bring my Claude Science work into Claude?**

*New to all this. I've been told that my saved work from the old Claude Science desktop app can be brought over. What's the link?*

Go to claude.ai/move-claude-science (the full address is https://claude.ai/move-claude-science). That is where work saved in the Claude Science desktop app gets added to Claude.

The step is needed because the standalone app has closed and Claude Science is now in Claude. Access to the app ended on December 16, 2026, or on January 8, 2027 for Enterprise plans. Your saved work won't be deleted, but it also won't appear in Claude on its own, so use that address to add it.